**Reviewing the Claude for Office Entra app. Three redirect URIs. Why three, and do tokens land in any of those URLs?**

Each URI serves a specific Microsoft sign-in path for the Claude Office add-ins, and none receives a Microsoft access token in the URL.

- `https://pivot.claude.ai/auth/callback` (Web platform) is the admin consent confirmation page. Microsoft sends it only `admin_consent` and `tenant`. Google sign-in for Vertex AI reuses it for its authorization-code redirect.
- `https://pivot.claude.ai/msal-redirect.html` (single-page application) is the Microsoft Authentication Library (MSAL) response bridge for Office on the web, where the host can't broker tokens natively.
- `brk-multihub://pivot.claude.ai` (single-page application) is the broker for Nested App Authentication, in which the Office host delivers the token to the add-in, on Office desktop and Mac.